The grammar state reset is the structured outputs behavior that keeps Claude's thinking outside the JSON schema. The Claude API compiles a schema into a grammar, and the state of that grammar resets between sections of the response. As a result, the schema does not constrain the thinking. A developer can count on this with Claude Mythos Preview and with any model whose version is 5.5 or lower, such as Claude Opus 5 or Claude Haiku 5.5.